An engineer is preparing an incident triage agent for launch. It checks a service's health, and the reading decides which dashboard it queries next. In testing, reasoning appears halfway through the run, and the engineer still has to choose output limits and forecast spending for runs with dozens of calls.

All three concerns point to interleaved thinking, which is Claude's thinking between tool calls. On Claude Platform it matters when an agent's next step depends on a tool's return value, when reasoning turns up partway through a tool loop, and when output limits or cost estimates are being set for a task with many tool calls. It is part of adaptive thinking, on by default in the Messages API and always on in Managed Agents, so the engineer should include it in the planning.